When a discussion with Claude produces decisions or insights worth keeping, they can be turned into a structured documentation page in Notion. The Notion Memory plugin from the Claude marketplace includes a skill for this job, which its listing says draws knowledge out of the chat context, gives it appropriate formatting and stores it in destinations such as wikis. That skill is named notion-knowledge-capture.